**Worked example: generating context for one chunk and reading the cache metrics (Python)**

This example follows the Claude Cookbook contextual retrieval guide of September 13, 2024. The goal is a situating context, meaning a brief description of what a chunk contains and its place in the document, produced through the Messages API with the Anthropic Python SDK. `MODEL_NAME` holds the model ID, and the two prompt constants wrap the document in `<document>` tags and the chunk in `<chunk>` tags.

```python
def situate_context(doc: str, chunk: str):
    return client.messages.create(
        model=MODEL_NAME,
        max_tokens=1024,
        temperature=0.0,
        messages=[{
            "role": "user",
            "content": [
                {"type": "text",
                 "text": DOCUMENT_CONTEXT_PROMPT.format(doc_content=doc),
                 "cache_control": {"type": "ephemeral"}},
                {"type": "text",
                 "text": CHUNK_CONTEXT_PROMPT.format(chunk_content=chunk)},
            ],
        }],
    )

response = situate_context(doc_content, chunk_content)
print(response.content[0].text)
print(response.usage.input_tokens)
print(response.usage.output_tokens)
print(response.usage.cache_creation_input_tokens)
print(response.usage.cache_read_input_tokens)
```

The function receives two strings: the entire document and a single chunk from it. Both travel in one user message. Only the first block, the document, carries `cache_control`, which lets that document be cached and reused for its other chunks. The chunk block has no such marker.

The description itself is in `response.content[0].text`. In the guide's sample run it identified the chunk as module documentation plus the `DiffExecutor` struct definition for a differential fuzzing executor. The four usage fields from that run were:

| Field | Value |
|---|---|
| `input_tokens` | 3412 |
| `output_tokens` | 76 |
| `cache_creation_input_tokens` | 0 |
| `cache_read_input_tokens` | 0 |

The last two fields report tokens written to and read from the prompt cache. Both were zero in this single call, so the sample shows where to look for caching activity without showing any savings.